**What a review log needs to record per plugin version**

To decide whether a flagged plugin must be fetched again, a Claude Enterprise review job can remember two things: the version ID it examined and the `content_scan` result at that time. The same ID always refers to the same files. If both match tonight's data, the version can be skipped. If the ID is new or the scan result is different, pull the served version's archive through the Plugins API with `GET /v1/organizations/plugins/{plugin_id}/versions/{served_version_id}/content`.